**How to install a Claude Code plugin and start using it (version 2.1.337)**

Claude Code 2.1.337, released on December 4, 2026, shortened several plugin install paths. Run `claude --version` first to confirm which version you have.

**1. Install from a git address in the terminal.** That release added `/plugin install <git address>`. You type or paste the address after the command, and the plugin can be used right away. Three address forms were accepted: `git@`, `https://` and `owner/repo`.

```
/plugin install owner/repo
```

**2. Install from outside the session you are working in.** A plugin may arrive through `claude plugin install` in another terminal, or through a SessionStart hook. From 2.1.337, a session that was already open could load such a plugin without `/reload-plugins`.

**3. Install from the VS Code extension.** Plugin installs in the extension were changed to ask only for required options that have no default, and the restart banner that followed saving them was dropped. The same release let `vscode://anthropic.claude-code/open` links accept prompts over 5,000 characters again.

**4. Check for an organization block if options are refused.** Version 2.1.337 changed three commands to refuse options for a plugin that your organization blocks:

- `claude plugin configure`
- `claude plugin install --config`
- `/plugin install`

When one of these commands will not take your options, find out whether your organization blocks the plugin before you retype the values, because the refusal is intended in that case.